`keenable-web` is a skill in the Keenable plugin for Claude that searches and reads the web with Keenable. According to the plugin's marketplace listing, it applies when a task needs current information, sources for a claim, documentation, release notes, news, prices, or the content of a known URL. It is the plugin's skill for everyday web research, sitting beside `keenable-deep-research`.